# Forum thread: pinning Rails and SQLAlchemy in a Managed Agents environment

**Question.** I am setting up a cloud environment in Claude Managed Agents (beta) with the Python SDK. The agent needs Rails 7.1.0 and SQLAlchemy 2.0.30 preinstalled. I wrote `"rails@7.1.0"` because that style works for my npm packages. Is one version format used everywhere? A PHP colleague will port this afterward.

**Answer.** The format follows the package manager. `@` is the form for `npm` (`"express@4.18.0"`) and `cargo` (`"hyperfine@1.18.0"`). For `gem`, use a colon, and for `pip`, use `==`:

```python
environment = client.beta.environments.create(
    name="rails-sqlalchemy-pinned",
    config={
        "type": "cloud",
        "packages": {
            "gem": ["rails:7.1.0"],
            "pip": ["sqlalchemy==2.0.30"],
        },
        "networking": {"type": "limited", "allow_package_managers": True},
    },
)

print(f"Environment ID: {environment.id}")
```

If you add more later, `go` takes a module path like `"golang.org/x/tools/cmd/goimports@latest"`, and `apt` takes system packages for apt-get, like `"graphviz"`.

The environment is the sandbox configuration. `"type": "cloud"` selects a cloud sandbox, and self-hosted sandboxes are the option for running on your own infrastructure. Keep `name` unique and descriptive so this environment is easy to distinguish from others.

**Follow-up on the port.** Field names change by SDK. In PHP, `allow_package_managers` becomes `allowPackageManagers` and `allowed_hosts` becomes `allowedHosts`, the same as in Java. C# and Go use `AllowPackageManagers` and `AllowedHosts`. Check `allow_mcp_servers` carefully if you use it: `allowMCPServers` in PHP, `allowMcpServers` in Java, `AllowMcpServers` in C# and `AllowMCPServers` in Go.